A medical writer at a drug developer spends weeks assembling study reports, and a colleague asks whether any company in their field has sped that up with AI.

Anthropic's Claude enterprise solutions page describes a large European life sciences company using Claude Code, Anthropic's tool for building software in natural language. Its clinical study documentation went from 10 weeks to 10 minutes, a result Anthropic labelled 1000x. The company explained its approach: "In a highly regulated industry, we can't just throw our data and information into a large language model and hope for the best. Our conversations with Anthropic really guided in the ways we can securely use Claude for planning, for strategic tasks, for code generation."